`appsforoffice.microsoft.com` and `ajax.aspnetcdn.com` are Microsoft domains that the Claude for M365 add-in always needs, in both the Anthropic API (1P) configuration with Claude accounts and the third-party platform (3P) configuration with Microsoft Entra ID. `appsforoffice.microsoft.com` supplies the Microsoft Office.js runtime script, which all Office add-ins require. `ajax.aspnetcdn.com` supplies the Microsoft Ajax JavaScript Library, used by Office and Office add-ins, and Microsoft lists this domain as required for Microsoft 365.